# Anatomy of a `prompts/list` response in MCP

In the Model Context Protocol (MCP), a client sends the `prompts/list` method to learn which prompts and prompt templates a server has. Specification version 2026-07-28 describes a successful answer as three nested layers.

The outer layer is `ListPromptsResultResponse`, the JSON-RPC envelope for a successful reply. It holds exactly three declared fields: `jsonrpc`, fixed at `"2.0"`; `id`, of type `RequestId`; and `result`, of type `ListPromptsResult`.

The middle layer is the result itself:

```ts
interface ListPromptsResult {
  _meta?: ResultMetaObject;
  resultType: string;
  nextCursor?: string;
  ttlMs: number;
  cacheScope: "public" | "private";
  prompts: Prompt[];
  [key: string]: unknown;
}
```

Four members are mandatory: `resultType`, `ttlMs`, `cacheScope` and `prompts`. Two can be left out, `_meta` and `nextCursor`. The index signature on the last line permits further keys. Of the two optional members, `nextCursor` handles pagination. It is an opaque string that marks the position after the last result returned, and its presence means that more results may be available.

The inner layer is each element of the `prompts` array. A `Prompt` stands for one prompt or prompt template on offer from the server, and it needs only a `name` string. Everything else is optional: a `title`, a `description` of what the prompt provides, an `arguments` array of `PromptArgument` objects used for templating, an `icons` array of `Icon` objects, and `_meta`, here a `MetaObject`.

The two `_meta` fields differ in type. On the result it is a `ResultMetaObject`, and on an individual prompt it is a `MetaObject`.